The number in `cache_missed_input_tokens` is a magnitude indicator. Claude API cache diagnostics includes this integer with the four `*_changed` types as an estimate of the input tokens that fell after the divergence point, which conveys how much cacheable prefix was lost. It is derived from byte lengths before tokenization. For that reason it is not a billing number, and it can differ from `usage.input_tokens` and occasionally exceed it.